A storefront connector in Anthropic's Small Business plugin means Shopify or Square. Having one connected is enough, on its own, to satisfy any gate (a skill's connector requirement for its connected path) that is written as "a CRM, a payments connector, or a storefront." The plugin's connector map gives the reason: order history is who bought what and when.